**Recognizing a successful Claude API token exchange**

When a developer verifies Workload Identity Federation by submitting an AWS-signed identity token to `https://api.anthropic.com/v1/oauth/token`, two things in the response show that the exchange worked. One is a credential string beginning with `sk-ant-oat01-`. The other is an expiry value counted in seconds. The Claude API returns the first under the name `access_token` and the second under `expires_in`.